**Q: After moving to `anthropic` 1.x, my custom headers misbehave: one with a `bytes` value raises, and one I send twice with different capitalization only shows up once. What happened?**

Both are changes in the `anthropic` Python SDK 1.x. Header values of type `bytes` now raise, so call `.decode()` on them first.

Header names are also matched case-insensitively when the SDK merges `default_headers`, `extra_headers`, `with_options(default_headers=...)` and `ANTHROPIC_CUSTOM_HEADERS`. A later entry replaces an earlier one of the same name, whatever its casing. If you relied on both lines being sent, send one comma-joined value. With made-up header names:

```python
raw_id = b"abc123"

extra_headers = {
    "X-Client-Id": raw_id.decode(),
    "X-Tag": "alpha,beta",  # was "X-Tag": "alpha" plus "x-tag": "beta"
}
```